`internal-investigation` is a reference skill in Anthropic's employment-legal (Employment Counsel) plugin, part of the anthropics/claude-for-legal repository. It holds four things that the `investigation-add` skill relies on when adding data to an open investigation: the detailed needle-finding process, the log entry format, the surface-ratio rules and the sources-checklist tracking. The `investigation-add` skill says to load `internal-investigation` before doing substantive work.